At an architecture firm on Claude Enterprise, a developer is building an internal index of the projects, files and chats that staff have created. Until now, an assistant has asked each team to send a list by email.

The Compliance API with a Compliance Access Key replaces that routine. The key starts with `sk-ant-api01-...` and is created in claude.ai on the API settings page, `claude.ai/admin-settings/api-access`, found as **API** under **Organization settings**.

This key type is used for the Activity Feed, chats, files, projects, sessions (in apps such as Cowork and Claude Code), users, organization metadata and organization settings. It works with every Compliance API endpoint except parts of the Safety Cases API. For the index, the developer asks a primary owner or organization owner to create the key with the scopes, meaning the named permissions, that the index needs.